In a design document for a port operator's billing tool, a developer wrote "the CC-4410 tag," while the administrator kept saying "the cost_code tag." They were naming two different halves of the same label.

A project tag, a beta feature of Claude Enterprise, is a key-and-value label on a claude.ai project. Take `cost_code` set to `CC-4410`:

- The **tag key** is `cost_code`. It is the category that the organization reports on.
- The **value** is `CC-4410`. It is the code itself.

The confusion has a simple cause: claude.ai calls a tag key a "tag." When the administrator says that she created a tag in claude.ai, she means the tag key, and the developer's Admin API code should treat it as one. A tag key takes either any valid value or only the values on a list that it keeps.